`InMeetingAICompanionController`, the AI Companion controller in the Zoom Meeting SDK for Android, has three checking methods shown in the partner-built Zoom plugin for Claude. `isAICompanionEnabled()` returns a `boolean` saying whether AI Companion is enabled for the meeting. `getAvailableFeatures()` returns a `List<AICompanionFeature>`. `isFeatureAvailable(...)` tests one feature, such as `AICompanionFeature.SMART_SUMMARY`, the auto-generated meeting summary. In this code, `aiController` is the controller:

```java
boolean isEnabled = aiController.isAICompanionEnabled();
List<AICompanionFeature> features = aiController.getAvailableFeatures();
boolean hasSummary = aiController.isFeatureAvailable(AICompanionFeature.SMART_SUMMARY);
```